# Code review: a Telegram channel and a monitor in a Claude Code plugin

The change under review adds this `.claude-plugin/plugin.json`:

```json
{
  "name": "my-plugin",
  "mcpServers": {
    "telegram": {
      "command": "node",
      "args": ["${CLAUDE_PLUGIN_ROOT}/server.js"],
      "env": { "BOT_TOKEN": "${user_config.bot_token}" }
    }
  },
  "channels": [
    {
      "server": "telegram",
      "userConfig": {
        "bot_token": {
          "type": "string",
          "title": "Bot token",
          "description": "Telegram bot token",
          "sensitive": true
        }
      }
    }
  ]
}
```

It also adds `monitors/monitors.json`:

```json
[
  {
    "name": "error-log",
    "command": "tail -F ${user_config.log_path}",
    "description": "Application error log"
  }
]
```

**Manifest: approved.** A channel is how an outside system, here a chat app, sends messages into a Claude Code session. A plugin builds one from an MCP server together with a `channels` entry bound to it. The binding is correct, since `"server": "telegram"` names an existing key in `mcpServers`, as required. The channel asks for its own bot token, and its `userConfig` follows the shape of the top-level `userConfig` key.

**Monitor: change requested.** A monitor is a background shell command, and its `command` is never given `${user_config.*}` values. As written, this monitor won't start. Switching to `CLAUDE_PLUGIN_OPTION_<KEY>` is no workaround, because monitor processes don't receive those variables. Path variables and `${ENV_VAR}` from the environment do work, and so does a fixed path:

```json
[
  {
    "name": "error-log",
    "command": "tail -F ./logs/error.log",
    "description": "Application error log"
  }
]
```

**A note for later.** If someone adds `experimental.monitors` to the manifest, whether as an inline array or a path to a JSON file, Claude Code will read that and ignore `monitors/monitors.json`.